The `auth` field in a Claude Tag API response describes a Bundle credential without its secret. For a new `bearer` credential it names the header and leaves out the value. No response from this beta API, which only Claude Enterprise organizations can use, holds the secret. A created credential looks like this:

```json
{
  "type": "bundle_credential",
  "id": "apc_01SvpyRQK3nN6eH9uhRA7n1q",
  "bundle_id": "capp_011CZkZjLP1cWxj5EtMmdgbq",
  "display_name": "Billing API",
  "allowed_hosts": ["billing.example.com"],
  "path_prefixes": [],
  "auth": {
    "type": "bearer",
    "headers": [{ "name": "Authorization" }]
  },
  "read_only": false,
  "last_used_at": null,
  "created_at": "2026-12-10T09:30:12Z",
  "updated_at": "2026-12-10T09:30:12Z"
}
```